# Recipe: one Python helper for client tool errors on the Claude API

A client tool is a tool that your own code executes when Claude returns a `tool_use` block. Two situations call for `is_error` set to `true`: the tool threw during execution, or the call itself was invalid. One plain Python function, with no SDK calls, can build the block for both.

```python
def error_result(tool_use_id, message):
    return {
        "type": "tool_result",
        "tool_use_id": tool_use_id,
        "content": message,
        "is_error": True,
    }

block = error_result(
    "toolu_01A09q90qw90lq917835lq9",
    "Error: Missing required 'location' parameter",
)
reply = {"role": "user", "content": [block]}
```

**Wrap it in a `user` message.** Some APIs carry tool output under a `tool` or `function` role. The Claude API puts `tool_result` blocks in the content array of a message with `"role": "user"`.

**Name the missing piece.** The message above tells the model, for example `claude-opus-5-6`, which required parameter was absent, so it can repeat the call with that value included.

**Count the attempts.** After an execution failure, Claude can send a fresh `tool_use` block or report the problem to the user. Since another call may follow, put a ceiling on retries in your loop.

**Leave server tools out.** Developers don't send `is_error` results for server tools, so never call this helper for one.

**Extend it for toolsets.** A result for a computer use or browser use member must also echo the call's `toolset_name`, which this helper omits.

**Enforce the schema separately.** To have tool inputs follow your schema, use strict tool use by setting `strict: true` on the tool definitions.